**Reusing a whole-application profile with a different key or bucket**

*Got one EFS user profile approved for our whole app. Can I use it with some other key and bucket too?*

No. A user profile that covers your whole application for Enterprise Frontier Safeguards (EFS) on Claude Platform is to be used only with the key and bucket that you hold. Holding that key and bucket is one of the two conditions that put you on the whole-application path, the other being that you answered No to the question about your end users. Keep the profile paired with that key and that bucket.